# Parallel tool use in the Messages API

A tool call is Claude's request, made in a `tool_use` block, for your code to run a function. Parallel tool use means that a single Messages API response carries several of these blocks. Each block has its own `id`, and the response's `stop_reason` is `tool_use`.

Claude does this by default whenever the tools it wants are independent of each other. A loop built on the Messages API therefore has to expect more than one call per response, run all of them and answer each one.

Consider Meridian, a fictional engineering consultancy whose Python script checks whether a job site is ready for fieldwork. The check needs the project's status, the weather at the site and the state of the permit, and no lookup depends on another. Claude asks for all three at once:

```json
{
  "role": "assistant",
  "stop_reason": "tool_use",
  "content": [
    {"type": "tool_use", "id": "toolu_01", "name": "get_project_status",
     "input": {"job_number": "MEG-2026-0142"}},
    {"type": "tool_use", "id": "toolu_02", "name": "get_site_weather",
     "input": {"site": "Riverside"}},
    {"type": "tool_use", "id": "toolu_03", "name": "get_permit_state",
     "input": {"permit_id": "P-88213"}}
  ]
}
```

The ids pair answers with requests. Every outcome returns to Claude in a `tool_result` block, and that block's `tool_use_id` field holds the id of the call it answers. The weather result, for instance, carries the `tool_use_id` value `toolu_02`.

The benefit is lower latency. When calls run one at a time, the user waits for each in turn. A Claude Academy demo of this site check, recorded in September 2026 on Claude Sonnet 5 (`claude-sonnet-5`), took 19.9 seconds with one tool call at a time and 10.8 seconds with parallel tool calls. Results may differ on newer models.